"It still works for me," says a contractor who builds meal-plan generators for gyms. His colleague's Claude API calls to Claude Sonnet 4.5 all fail, while his own requests to the same model through Amazon Bedrock (`bedrock-runtime`) succeed.

Both observations are consistent. Claude Sonnet 4.5 was retired on November 30, 2026 on Anthropic-operated platforms: the Claude API, Claude Platform on AWS, Claude Models on Google Cloud (Anthropic managed) and Microsoft Foundry. Amazon Bedrock is partner-operated and sets its own retirement schedule, and the model remained available on `bedrock-runtime` as a deprecated model.

Deprecated means functional but no longer recommended, and deprecated models are likely to be less reliable than active ones. The contractor should look up the date in the Amazon Bedrock (`bedrock-runtime`) model table. His colleague should switch to `claude-sonnet-5-6`, the recommended replacement.